**Am I right that a single Claude Code plugin command can use a script, an agent, a skill and a template together?**

Yes. The "Multi-Component Workflow" example in the plugin-dev command-development skill shows this. The file is `commands/complete-review.md`, and its stated use case is a complex workflow using agents, skills and scripts, with a plugin template shaping the report. It begins:

```markdown
---
description: Comprehensive review using all plugin components
argument-hint: [file-path]
allowed-tools: Bash(node:*), Read
---

Target file: @$1
```

The `argument-hint` shows that the command expects a file path, and `allowed-tools` lists `Bash(node:*)` and `Read`. The line `@$1` references the target file given as the first argument. The example's listed key features are a multi-phase workflow, the combination of scripts, agents and skills, template-based reporting and prioritized outputs.